Engineering manager Noor leads a team that builds patient intake software. She wants Claude to comment on each GitHub pull request and to keep watch over the team's repositories. Her company is on Claude Enterprise and has applied the HIPAA configuration, the organization setting that brings Claude Code (local mode) and Cowork (local mode) under its Business Associate Agreement (BAA) with Anthropic.

The two products matching her goals are Claude Code Review, which reviews GitHub pull requests, and Claude Security, the managed service that monitors repositories. Both are marked "Not available" for as long as the HIPAA configuration is applied. They are off, no setting in the organization turns them on, and the question of BAA coverage doesn't come up for them.

Noor should leave both out of her rollout plan for this organization.